**Q: My understanding is that the Perplexity Computer plugin is one-way: once a dashboard goes from Claude to Perplexity, I can't see anything about it from Claude anymore. Correct?**

No, you keep a view of the work from Claude. After you send a dashboard, Perplexity Computer rebuilds it in a new thread, and the plugin lets you follow that thread from the Claude side. You can read the thread's status and its messages, see which files Perplexity Computer produced, and get download links for those files. So you can check on the thread and collect links to its output while in Claude, and you can keep working on the thread itself in Perplexity.